**`BetaManagedAgentsSessionMultiagentSubagents`**

`BetaManagedAgentsSessionMultiagentSubagents` is a union type in the Claude Managed Agents beta Sessions API. It records whether the agent can spawn session threads, and it takes one of two forms. `BetaManagedAgentsSessionMultiagentSubagentsEnabled` carries `type: "enabled"` and means the agent can spawn session threads. `BetaManagedAgentsMultiagentSubagentsDisabled` carries `type: "disabled"` and means the agent cannot.

```
BetaManagedAgentsSessionMultiagentSubagents =
  BetaManagedAgentsSessionMultiagentSubagentsEnabled
  or BetaManagedAgentsMultiagentSubagentsDisabled
```